A marketing lead at a furniture maker keeps hearing that shoppers ask AI assistants which sofa to buy, and she wants an organized way to study how her brand appears in those answers. One option is AI Visibility - Automations.app, a plugin listed in the Claude marketplace on claude.com. Its listing describes it as 14 evidence-based skills. According to the listing, the skills cover sampled AI answer visibility, prompt panels, brand mentions, citations, recommendations, competitive gaps, factual accuracy, variation and reporting across AI assistants. Her question touches several of these topics at once: whether the brand is mentioned, whether it is recommended, and whether what is said about it is accurate. To get the plugin, she uses the "Add to Claude" link on the marketplace page, which opens in a new tab.